Leaving the bad turn behind is how you retry after Claude's output misses its schema: start a fresh tool runner whose message list doesn't contain that turn. Two symptoms tell you a retry is needed. The Claude SDK tool runner (beta), which handles the tool-calling loop for you, either exits its loop, provided your code didn't alter the messages during that turn, or, when a JSON output format is set, it can raise a parse error. On models later than Claude 5.5, the stop reason behind this rare event is `schema_enforcement_failed`.